**`registry.js` in the fraud-detection skill**

`registry.js` is the part of the fraud-detection skill in Anthropic's anthropics/healthcare repository that auto-discovers detector files, the `scripts/dNN-<slug>.js` modules that check claims. Once it finds a new detector, SCHEME, LINKS, NEEDS_JUDGMENT and COVERED_SCHEMES derive automatically, and `screen.js` writes the detector roster into the meta of `referrals.index.json` for the sandboxed workflows. Three edits stay manual: ROW_SPECS in `source-row.js` (only if the detector has a citable reference-table row), the grid in `ARCHITECTURE.html`, and a table row in `REFERENCE-DATA.md`.